**Choosing between p50 and p90**

p50 (the median task time) and p90 (the time 90% of tasks finish within) do not always move together when a latency lever is applied to a Claude API agent. The Claude Cookbook's latency optimization notebook advises favoring whichever one users feel more. A person on a call notices long silences, which makes p90 the priority there. Someone waiting for a finished result feels the typical wait, which p50 measures. Stalls rarer than these call for a limit on the longest task.